**Q: If I test 20 metrics at p=0.05, I should expect about one false hit, right? And what's the fix?**

Right. The statistical-analysis skill in Anthropic's Data Analyst plugin calls this the multiple comparisons problem: when many hypotheses are tested, some will be "significant" by chance, and testing 20 metrics at p=0.05 means about one will be falsely significant. The skill offers two remedies. One is the Bonferroni correction, which divides alpha, the significance level, by the number of tests. The other is reporting how many tests were run. Claude is also told to note it when many segments were examined before one was found to differ.